`src/main.rs` is the file whose contents get replaced with the program in the Rust quickstart for the Claude API. It belongs to a project made by `cargo new claude-quickstart`. Two crates are added to that project: `anthropic`, the Anthropic Rust SDK, and `tokio`, with its `macros` and `rt-multi-thread` features enabled. Once the file holds the new code, `cargo run` starts it.

```bash
cargo new claude-quickstart && cd claude-quickstart
cargo add anthropic
cargo add tokio --features macros,rt-multi-thread
# replace src/main.rs
cargo run
```